A developer at a tutoring company is building an admin screen that shows only each tutor's name and email. She wonders whether Zoom offers a way to ask for just those fields.

The Zoom plugin, a partner-built plugin in Anthropic's knowledge-work-plugins GitHub repository, covers this in the Zoom GraphQL API (Beta) reference inside its rest-api skill. The reference presents the Zoom GraphQL API as an alternative to REST. REST APIs have fixed endpoints, whereas the GraphQL API provides a single endpoint for both querying (reading) and mutating (changing) Zoom data, and the client requests exactly the data it needs. The reference marks the API as beta and says it requires signup. For her screen, she names only the fields she wants:

```graphql
query {
  users(first: 10) {
    edges {
      node {
        id
        email
        firstName
        lastName
      }
    }
  }
}
```